**Imaging equipment specs can live outside the protocol itself, right? I'm using the template from Anthropic's clinical-trial-protocol skill.**

Right. Under Section 8.2, Safety and Other Assessments, the template in the anthropics/healthcare repository allows equipment specifications to be described in the study's MOP or in a separate SOP. The same holds for details on how to perform the imaging in a standard fashion. What the protocol itself must do for radiographic or other imaging assessments is state the specific imaging required. As appropriate, it also describes what is needed to perform the specialized imaging.